**My Go service gets documents three ways: uploaded PDFs, links to PDFs, and pasted notes. How do I decide what to build for each before sending it to Claude?**

Choose the source struct by where the content is, then hand it to `anthropic.NewDocumentBlock`, a generic helper in the Anthropic Go SDK that accepts all three. Uploaded PDF bytes held in memory get base64-encoded and go in `Base64PDFSourceParam`. A PDF at a web address uses `URLPDFSourceParam`, and pasted notes use `PlainTextSourceParam`.

```go
// uploaded PDF, after base64.StdEncoding.EncodeToString(pdfBytes)
anthropic.NewDocumentBlock(anthropic.Base64PDFSourceParam{Data: b64})

// linked PDF
anthropic.NewDocumentBlock(anthropic.URLPDFSourceParam{URL: "https://..."})

// pasted notes
anthropic.NewDocumentBlock(anthropic.PlainTextSourceParam{Data: "..."})
```

The resulting block goes into `anthropic.NewUserMessage` for your Claude API request.